**Q: Do hooks only see what the main agent does? I figured a subagent's work in the Claude Agent SDK would go unrecorded because it runs in its own context.**

Hooks can record a subagent's activity too. Hooks are scripts that execute automatically on events such as tool calls, and the Claude Cookbook's chief of staff example for the Python SDK uses them to log work done by a subagent. If its financial-analyst subagent invokes the `hiring_impact.py` script, that is logged in `chief_of_staff_agent/audit/tool_usage_log.json`.

The same example keeps a second log: when one of the agents updates the financial report, the edit or write activity is recorded in `chief_of_staff_agent/audit/report_history.json`. The hook scripts live in `chief_of_staff_agent/.claude/hooks` and are configured in `chief_of_staff_agent/.claude/settings.local.json`, which an explicit `setting_sources` list loads only when it includes `"local"`.